**Research report not in `artifacts`**

*A user ran Claude's Research feature in a claude.ai chat and got a long report. I fetched the chat through the Compliance API and `artifacts` doesn't list it. Is the report lost?*

It isn't lost; look in the message body. A report from the Research feature can be absent from `artifacts`, the array where Get chat messages lists versioned documents that the assistant generated or updated. When that happens, the report's text is in the message's `content` instead. An exporter for Claude Enterprise chats that collects documents only from `artifacts` can therefore miss such reports, so save each message's `content` blocks as well.